Seat assignments at a community theater are handled by an agent whose tools reserve and release seats. Its developer wants to fire the same Claude API request twice to see whether the repeat reads from the prompt cache, and the configuration on his laptop points at the live box-office database.

That double send is a cache probe, a scratch script that issues one representative request twice, byte-identical, and checks whether the second response's `cache_read_input_tokens` is above zero. It carries two costs. The calls spend real tokens, so the run needs approval from whoever is paying. The probe may also execute the project's tools, and these tools mutate state: a test could hold real seats. Before running it, he should point the probe at a scratch environment, such as a throwaway copy of the seating data, where a stray reservation does no harm.